The `morning-plant-pulse` skill of the Claude for Manufacturing plugin writes a `## Dashboards` line on the Open work page, which is where the link to a site's Operations Command Center dashboard is saved. When that page cannot be written, the skill gives Claude three steps: find the dashboard by its exact title, report the URL, and say that the link was not saved. The title follows the pattern "<Site>: Operations Command Center".